A solar installer sizes rooftop systems for a whole neighborhood using a program that its lead agent writes, with one worker per address. The developer dreads opening a connection per worker just to show overall progress and catch approval requests.

One connection is enough. In Claude Managed Agents (beta), this is a workflow run, and it shows on the primary thread at `/v1/sessions/{session_id}/events/stream` in three ways:

- **Run events:** `workflow_run.*` events arrive on this stream.
- **Lifecycle events:** each run thread sends `session.thread_created` carrying the run's `workflow_run_id`, plus `session.thread_status_running`, `session.thread_status_idle` and `session.thread_status_terminated`.
- **Calls that wait on you:** the server cross-posts a run thread's tool calls that need your client, as for any child thread.

A run thread's prompt is the exception. That `agent.thread_message_received` event stays on the thread's own stream.